A cloud engineer at a games studio keeps analysis data in S3. To get usage logs from Claude Desktop on third-party (3P) there, he was about to write a nightly script that uploads files from the collector's disk.

The OpenTelemetry Collector's S3 exporter, part of its contrib distribution, writes to the bucket directly. He gives the collector credentials that can write to the bucket, fills in the region and bucket name, and restarts the collector:

```yaml
exporters:
  awss3/claude:
    s3uploader:
      region: <region>
      s3_bucket: <bucket-name>
      s3_prefix: desktop
      unique_key_func_name: uuidv7  # no two files get the same name
    marshaler: otlp_json
service:
  pipelines:
    logs:
      receivers: [otlp]
      exporters: [awss3/claude]  # plus your existing exporters
```

He lets only the people who analyze the files read the bucket, as the records identify the user and, with content capture on, hold what people type and what Claude answers. The files hold every log that the pipeline receives, including logs from other applications.